When the Claude for Teachers skill `k12-lesson-differentiation` finds no sign of the teacher's state, its next move depends on the subject. Math and ELA proceed with CCSS and science with NGSS, the national default standards, and the teacher plan gains one footer line: "Standards applied using [CCSS / NGSS] — if you're in Texas, Virginia, Oklahoma, or another state with a distinct framework, share your state and I'll re-anchor." For social studies, Claude is told to ask which state the teacher works in before going further.